**The `anthropic_api_key` input and LLM gateways**

`anthropic_api_key` is an input of the Claude Code GitHub Actions step, and it overrides the `ANTHROPIC_API_KEY` environment variable. When you route the action through an LLM gateway, an organization's proxy between Claude Code and the model provider, remove this input from the step. If it was the only input, delete the step's `with` key as well. A step for an `x-api-key` gateway then looks like this:

```yaml
steps:
  - uses: anthropics/claude-code-action@v1
    env:
      ANTHROPIC_BASE_URL: https://llm-gateway.example.com
      ANTHROPIC_API_KEY: ${{ secrets.GATEWAY_API_KEY }}
```